A `null` value is the signal that no pages remain when reading sessions from the Claude Platform Compliance API. Code that checks for `has_more` finds nothing, because responses for local sessions, remote sessions and session messages leave that field out. Until the `null` arrives, each request sends back the token from the last response exactly as received, in the opaque `page` parameter. The field that holds both the token and the final `null` is `next_page`.